**Do I look the channel up before every Claude Tag update?**

*Q: My job edits the same Slack channel's Claude settings weekly. Config has Slack's `T…` and `C…` IDs. Lookup each run?*

Look it up once and keep the result. Updates in the Claude Tag API (beta, Claude Enterprise organizations only) go to the channel's `slch_` ID. You get that ID by listing channels, filtered by Slack's own workspace and channel IDs. In Python:

```python
client = anthropic.Anthropic()

page = client.beta.organization.claude_tag.slack_channels.list(
    slack_workspace_id="T01ABCD2EFG",
    slack_channel_id="C05HJKL6MNP",
)

for channel in page.data:
    print(channel.id)
```

Store `channel.id` in your config and pass it to later updates. The client needs an Enterprise Admin API key in `ANTHROPIC_API_KEY`. An empty list means you should check under the Grid's ID on a Slack Enterprise Grid, and otherwise set up the channel.